Port 6277 is where a developer building a Python MCP (Model Context Protocol) server will typically find the browser-based MCP Inspector. That port is the usual case rather than a guarantee, so the address to open is the local URL handed back when the development server starts. Both the development server and the URL come from one command in the Python MCP SDK:

```bash
mcp dev mcp_server.py
```